**Q: Is there something for Claude that tells me what an Uber ride would cost, and where does it work?**

Yes. The Claude marketplace lists an Uber plugin whose tagline is "Get Uber price & time estimates for any ride option". It covers both sides of the question a rider usually has, which are how much a trip costs and how long the timing looks. According to its listing, the plugin provides accurate, real-time Uber fare estimates between any two locations in the United States. The stated coverage is therefore trips whose start and end points are both in the United States, and the claim of accuracy is the listing's own description of the plugin.